After a community garden's planning week, the volunteer coordinator faces a shared board crowded with typed ideas, photos of plots, voice recordings, short clips, and attached documents. He wants the main themes, and every mention of irrigation, without opening each item.

The board lives on Padlet, so the Padlet connector for Claude applies. It can read, search, and summarize board content, which covers both the hunt for irrigation mentions and the overview of themes.

Typed text is only part of what it handles. The connector includes AI analysis of attachments of four kinds: images, videos, audio, and documents. The photos, clips, recordings, and files on his board all fall into those categories. Among the connector's tools is one named `analyze_post_attachments`.